The monitoring vendor's API key is due for replacement at a company that makes a farm-equipment diagnostics assistant. Its Claude telemetry setup was just imported into Terraform as an `anthropic_beta_telemetry_destination`, and the engineer can't find the key in `generated.tf` to edit it.

The key travels in the request headers that the destination sends to the observability platform. Importing with the Anthropic Terraform provider leaves those headers in place on the destination. The API, however, never returns header values, so the generated configuration has no `headers_wo` argument.

To manage the headers from Terraform, the engineer adds two things in the same apply: `headers_wo`, the write-only argument holding the header values, and a new `headers_wo_version`. A variable that feeds `headers_wo` should be declared with `ephemeral = true`, which keeps its value out of saved plans.